# Checklist: the nightly scheduled task produced nothing this morning

A Claude Code cloud scheduled task (research preview) runs a saved prompt on your repositories in the cloud. When an expected run is missing, work through these checks at `claude.ai/code/routines`.

**1. Is the task still on?** A task whose model requires usage credits on your plan can have its next run skipped by claude.ai and be turned off with a usage credits notice. The detail page gives you two paths: turn the task back on and use usage credits, or switch its model before turning it on.

**2. Is the feature on for your organization?** On Team and Enterprise plans, the **Scheduled tasks** toggle at **Organization settings > Capabilities > Remote sessions** stops existing tasks when it is off and makes the CLI's `/schedule` command unavailable. Local configuration can't change this, so ask an Owner to turn it on. Seeing `/schedule` in a CLI older than v2.1.227 proves nothing: those versions still showed the command, and claude.ai rejected the task when Claude tried to create or run it.

**3. Was Claude already at capacity?** Look under **History**, where warnings open with "The last run" or "This didn't run". If "This didn't run" says that you or your organization had reached the limit for tasks Claude can work on at the same time, the task is fine as configured. Use **Run now** later or wait.

**4. Is the code reachable?** "The last run didn't start because its repository or branch wasn't available." calls for three checks: each repository has the branch the run starts from, your GitHub access covers each repository, and your GitHub connection hasn't expired. Reconnect GitHub if it has.

A **History** warning disappears when a later run starts.